A handle address is the sender ID that the Claude Code iMessage plugin works with. It is either a phone number in `+country` format, such as `+15551234567` (the `+` stays, with no spaces or dashes), or an Apple ID email, such as `someone@icloud.com`. The form matches what Messages.app shows at the top of the conversation. When the exact form is unclear, it appears in the `chat_messages` tool output or, under the `pairing` policy, in the pending entry in `access.json`.